`ant auth logout` comes in a narrow form and a broad form in the `ant` CLI for the Claude API. Run as is, it touches just the active profile (the stored sign-in that commands use when they name none) and removes its stored credentials. That profile's organization and workspace settings survive. Adding `--all` clears each profile you have, together with those organization and workspace settings.

```bash
ant auth logout        # active profile's credentials only
ant auth logout --all  # every profile, settings included
```